**Finding out whether an uploaded file carries a Purview label (Inference hooks)**

An AI security server, the HTTPS service that returns allow or deny verdicts for Inference hooks in Claude Enterprise, may want to know which Microsoft Purview sensitivity labels an upload carries. Four outcomes are possible: `found`, `unreadable`, `not_applicable`, and `not_checked`. The first brings up to 16 unordered entries in `labels`, or zero entries when no label turned up. The second and fourth explain themselves with `reason`, while `found` and `not_applicable` have no such field. These outcomes are the `type` values of `file.sensitivity_labels` in the file frame, the request sent for an upload under the beta file checks.